`pause_after_compaction` produces pauses with two possible stop reasons, so the stop reason alone is a poor detector. In the Claude Messages API's threshold compaction beta (`compact_20260112`, automatic summarization at a token threshold), a normal pause ends with `compaction`, and a pause where safeguards blocked the summary ends with `refusal`. Both responses include a content block whose `type` is `"compaction"`. Searching the response content for that block finds every pause.